**`http.sslCAInfo` and distrusted certificate authorities**

When git's system-level configuration names a certificate file in `http.sslCAInfo`, Claude Desktop on 3P doesn't hand git that file as it is for a git plugin marketplace. Git gets a copy without the certificate authorities that Claude Desktop distrusts. With Apple's git on macOS, the same filtering applies to git's default certificate file, though git still accepts a certificate that macOS itself trusts. In other cases, such as git using the certificate store of Windows or Linux, Claude Desktop leaves what git trusts unchanged.